Two weeks after launch, Greta reviews her market-analysis agent on the Claude API. Long conversations continue and notes carry over between sessions, yet the summaries omit the pricing figures that her analysts care about, and the saved notes are too vague to reuse. She changed no settings.

She is running compaction (`compact_20260112`, beta header `compact-2026-01-12`), which summarizes a long transcript, and the memory tool (`memory_20250818`, no beta header), which stores notes outside the context window. The default behavior of both is enough to get started. The quality of a compaction summary and the usefulness of what lands in memory, however, both depend on guidance that the developer provides.

For compaction, Greta can use the `instructions` option and replace the default compaction prompt so that it preserves what her agent needs. For memory, she can guide what the agent writes to `/memories`.